**The exemption check and its one ambiguity**

The data retention exemption, obtained through the Enterprise Frontier Safeguards (EFS, in beta) application, can be verified with a single request. Send it to a supported Covered Model, meaning a model that requires data retention, from a Legacy zero data retention (Legacy ZDR) workspace in an internal use organization. Success shows that the exemption is active. A data retention error has two possible causes: the organization lacks the exemption, or the exemption doesn't support the chosen model.